First-time entrepreneurs and established brands that are scaling are the two groups named as users of one ecommerce platform in the Claude marketplace. Its listing claims to supply everything a person needs to begin building an ecommerce website with AI and to grow their business, and it notes "Free trial available for new users." The platform making these claims is Subbly.